Investigators drafting the safety portion of an NIH-funded Phase 2 or 3 trial under an Investigational New Drug (IND) or Investigational Device Exemption (IDE) application can follow a suggested order of headings. After 8.3.6 on serious adverse event reporting come Reporting Events to Participants (8.3.7), Events of Special Interest (8.3.8), Reporting of Pregnancy (8.3.9) and Unanticipated Problems (8.4). That sequence appears in FDA-Clinical-Protocol-Template.md, which Anthropic includes among the assets of the clinical-trial-protocol skill in the anthropics/healthcare repository on GitHub.